Marco, a technical lead at a museum's digital department, is reviewing a plugin before his team adopts it. He needs to know which operations an agent would be offered for the team's planned items of work: reading them, searching them, changing them.

The Pathmode plugin in the Claude marketplace, which connects AI agents to a product team's Intent Layer, lists eleven tools with "intent" in their names:

```
get_current_intent
list_intents
get_intent
get_intent_relations
search_intents
analyze_intent_graph
create_intent
update_intent
update_intent_status
intent_save
intent_export
```

Going by the names, Marco sees get, list, search and analyze tools alongside create, update, save and export tools, so the list is not limited to lookups. He notes two separate update tools, `update_intent` and `update_intent_status`, and two names that begin with `intent_`: `intent_save` and `intent_export`.